The Claude Platform Compliance API is documented on the Anthropic Trust Center. Anthropic's March 30, 2026 announcement of the API, which gives admins programmatic access to audit logs across their organization, directs readers there to learn more. Enabling the API is a separate matter, handled by contacting the organization's Anthropic account team.